Leaving the thinking-depth control unset on the Claude API gives different results on different models. Claude Fable 5.2 falls back to `high`. The legacy Claude Opus 5.5 falls back to `medium`, and so do Claude Opus 5.6, Claude Sonnet 5.6 and Claude Haiku 5.5. These fallback values are the defaults of the effort parameter. They also indicate support, because a Claude model listed with no default effort value doesn't support effort at all.